The Anthropic account representative handles two zero data retention (ZDR) matters for customers of Claude Models on Google Cloud (Anthropic managed). The first is the request for ZDR itself. The second is whether the organization qualifies to use Covered Models, such as Claude Opus 5.6, under ZDR, since those models otherwise require 30-day data retention. An organization that doesn't qualify has two options: keep workloads needing ZDR on a model without the 30-day requirement, or turn to one of the other ways to use a Covered Model.